# How to work with nested data and text patterns in each warehouse

These steps follow the SQL dialect reference that ships with the data-context-extractor skill in the data plugin of Anthropic's knowledge-work-plugins repository.

**1. Flatten the array.** Flattening opens an array column so that its elements can be queried. Use `UNNEST(array_column)` in BigQuery and PostgreSQL, keeping in mind that Redshift's array support is limited. In Snowflake, call `FLATTEN(array_column)` and read each element through `value`. Databricks/Spark SQL uses `EXPLODE(array_column)`. MySQL has limited native support for arrays, so they are often stored as JSON.

**2. Read the field inside a nested value.** A struct is a column with named fields, and BigQuery and Databricks reach those with a dot: `struct_col.field_name`. Snowflake reads variant and JSON fields with a colon, `variant_col:field_name`. Databricks offers `json_col:field_name` or `GET_JSON_OBJECT()` for JSON. MySQL has `JSON_EXTRACT(col, '$.field')` and `col->>'$.field'`. In PostgreSQL/Redshift, pick the operator by the result wanted: `json_col->>'field_name'` gives text, and `json_col->'field_name'` gives JSON.

**3. Filter on text.** `LIKE` works in all five dialects. Regular expressions need the dialect's own form: `REGEXP_CONTAINS(col, r'pattern')` in BigQuery, `REGEXP_LIKE(col, 'pattern')` in Snowflake, `col ~ 'pattern'` in PostgreSQL/Redshift, `RLIKE` in Databricks/Spark SQL and `REGEXP` in MySQL.

**4. Apply the notes that belong to one dialect.** When aggregating in BigQuery, remember that most functions ignore NULLs, and use `IFNULL()` or `COALESCE()`. PostgreSQL/Redshift has a native BOOLEAN type, written with `TRUE` and `FALSE`. Databricks adds two Delta features: `DESCRIBE HISTORY`, and time travel with `VERSION AS OF`.